**My app's user is just an attendee, not the host. Can they still do anything about Zoom's AI features being on or off?**

They can ask the host. In the Zoom Meeting SDK for Windows, `IMeetingAICompanionController` has request methods for non-host users who want all AI Companion features toggled. Each request has its own check. According to the partner-built Zoom plugin in Anthropic's knowledge-work-plugins repository, you call `RequestTurnoffAllAICompanions()` after `CanRequestTurnoffAllAICompanions()`, or `RequestTurnOnAllAICompanions()` after `CanRequestTurnOnAllAICompanions()`. The off methods are spelled `Turnoff`, with a lowercase "o", while the on methods use `TurnOn`.

```cpp
// For non-host users
if (aiCtrl->CanRequestTurnoffAllAICompanions()) {
    aiCtrl->RequestTurnoffAllAICompanions();
}

if (aiCtrl->CanRequestTurnOnAllAICompanions()) {
    aiCtrl->RequestTurnOnAllAICompanions();
}
```